The `slint` component is one of the two parts of Slint AI Plugins, a plugin in the Claude marketplace. Its description says to use it when writing, editing, debugging or reviewing `.slint` UI code. It also applies when that UI code is being wired to another language, and the description names four of them as "Rust/C++/JS/Python".